An analyst building a sales-forecasting agent has a folder of captured conversations and a small testing budget. Before paying for a replay, she wants to know whether the files contain any model reasoning to test.

Her agent uses Claude Fable 5.2, where preserved thinking makes the Claude API verify each replayed `thinking` block against the conversation before it. A capture with no such blocks tests nothing, so the step before a replay is to count the `thinking` blocks in the captured assistant turns. The probe script does this:

```text
python3 shared/preserved-thinking-migration/drop_block_probe.py captures/ --dry-run
```

With `--dry-run`, the probe validates the capture, prints the plan, including the number of thinking blocks it will replay, and sends nothing. A real replay requires `--yes`, and each `/v1/messages` request in it is billed.